A working agentic development environment on Amazon Bedrock, tuned to the participant's own team, was the result that one Code with Claude session said attendees would take away after 45 minutes. Per its description, the steps toward that result included teaching Claude Code the team's conventions with CLAUDE.md. That session was "AI with Claude on AWS: From Code to Orchestration."